**How do I let staff pull their claude.ai conversations into Claude Desktop under our organization? A few local sessions also got left behind in the migration.**

The import wizard handles both, and an admin has to allow it first. In the Enterprise Admin Console, open the **Capabilities** page under **Organization settings > Desktop 3P**, find **Claude.ai data import**, and turn on the **Enable import** switch. It is off by default.

With it on, Claude Desktop users can run the import wizard to bring in their claude.ai conversations and any local sessions that the migration left out. Don't confuse it with **Automatically import earlier third-party sessions**, a separate switch in the same group that copies earlier work on the device without asking users.